Writing an onboarding runbook for a dog-grooming scheduler that drafts customer texts with the Claude API, an engineer needs the order of clicks for giving a new environment keyless access.

The feature is Workload Identity Federation, which accepts JWTs from your identity provider in place of static keys. An organization admin opens `platform.claude.com/keys/workload-identity` in the Claude Console, selects **Connect workload** and follows the wizard:

1. Choose the identity provider.
2. Fill in the issuer configuration, the match conditions for incoming JWTs, and names for the service account and the federation rule.
3. Optionally verify the issuer.
4. Test the connection.

This single guided flow creates all three resources: the issuer (the registered provider), the service account (the identity the workload acts as) and the federation rule that binds them. If the team later prefers scripts to clicks, the Admin API manages the same resources programmatically.